**How do I pull a dangerous tool, or tighten a rule, mid-conversation without rewriting what Claude already saw?**

Append the change. To take away a tool for safety, add a `tool_removal` block to the running conversation. To change an instruction for safety, add a system message. The `tools` array and the `system` field stay as they were in the last successful request.

The reason is preserved thinking: the Claude API checks that the conversation before each replayed `thinking` block is unchanged, and editing `system` or `tools` counts as a change, while appended content doesn't touch what came earlier.

Appending is not enough when those fields hold a secret, injected text or personal data you must delete. That content has to be removed, and all of the conversation's thinking blocks deleted with it.